**`idempotentHint` and `openWorldHint` (Claude Agent SDK)**

`idempotentHint` and `openWorldHint` are two of the Boolean tool annotations, the optional metadata that describes a custom tool's behavior in the Claude Agent SDK for TypeScript and Python. `idempotentHint` defaults to `false` and states that repeated calls with the same arguments have no additional effect. `openWorldHint` defaults to `true` and states that the tool reaches systems outside your process. Like all annotations, both are descriptive metadata and are not enforced.

```typescript
// fifth argument to tool()
{ annotations: { idempotentHint: true, openWorldHint: false } }
```